Schema-conforming JSON that needs no extraction step is the easiest form of answer to consume from Claude Sonnet 5.5, and it comes with a tradeoff. When the reply contains nothing except JSON, the model cannot reason in the visible text, so all working out must happen in its thinking, and accuracy on multistep tasks can fall when that thinking is skipped. This is how structured outputs behaves on the Claude API, and it remains the recommended option where available.